Two engineers at a travel startup, Noor and Elias, each wrote a prompt for the same Claude API feature, and each is sure theirs is better. The debate has outlasted two meetings.

A prompt evaluation workflow can decide it, because its key benefit is an objective measurement of prompt performance. Both prompts are run over the same eval dataset of sample inputs, a grader scores Claude's responses, and each version ends up with an average. From there the team can compare the versions numerically, use whichever has the best score, and keep iterating in search of an even better approach. In Claude Academy's example, prompt v1 scored 7.66 and prompt v2 scored 8.7, which makes v2 the one to use.